Claude Fable 5.1 handles complex visual inputs, such as dense charts, best when it can work on them iteratively. That means analyzing the image, cropping to the part in question, visually verifying what it sees there, and repeating as needed. The model needs tools for this loop: either a container that holds the raw images along with image-processing libraries, or at least an image-cropping tool.